**Q: Disabled `inline_agents` on my Claude Managed Agents agent, got a 400. Cause?**

Check for an empty `predefined_agents` list. In a `multiagent_20261001` block, when `subagents` or `workflows` has inline agents (unsaved agents defined on the fly) turned off, that same setting must list at least one agent. An empty list makes the request fail with a 400 error. Both lists are empty by default and are separate, so filling the `subagents` list doesn't satisfy `workflows`.

For updates, the server validates the settings in the state they end up in once the update is applied. An update that leaves inline agents off with no listed agent therefore fails as well. Managed Agents is in beta, and Amazon Bedrock doesn't support this `multiagent` type.